A cheesemaker's batch-logging agent needs its ripening notes at hand in every run. The developer's plan is a startup script that downloads the notes into the container, plus a paragraph of prompt text that announces their existence.

Claude Managed Agents covers both parts through memory stores (public beta), which are collections of small text documents that persist across sessions. Listing a store in the session's `resources[]` mounts it into the container as a filesystem directory. The agent reads and writes it with its ordinary file tools, and a system-prompt note tells the agent that the mount is there. In Python:

```python
session = client.beta.sessions.create(
    agent=agent.id,
    environment_id=environment.id,
    resources=[
        {
            "type": "memory_store",
            "memory_store_id": store.id,
            "access": "read_write",
        }
    ],
)
```

The store must be listed when the session is created, since `sessions.resources.add()` does not accept `memory_store`.